To print who is in a breakout room, with each person's name and status, a Zoom Windows Meeting SDK app draws on two objects. The name behind a user ID is looked up on the Data role's interface with `IBOData::GetBOUserName(userId)`. The rest belongs to the room object, `IBOMeeting`: the room's own name through `GetBOName()`, its list of user IDs through `GetBOUserList()`, and a user's status, typed `BO_USER_STATUS`, through `GetBOUserStatus(userId)`.

```cpp
std::wcout << L"  Room: " << room->GetBOName() << std::endl;   // IBOMeeting*
BO_USER_STATUS status = room->GetBOUserStatus(userId);         // IBOMeeting*
std::wcout << data->GetBOUserName(userId) << std::endl;        // IBOData*
```